**The Auto mode test says to check a gateway, but we use the Claude API**

*I'm testing Auto mode checks for Claude Desktop on 3P ahead of the February 16, 2027 end of Claude Code's built-in safety check. The results table points me at a gateway. Our `inferenceProvider` is `anthropic`, so what am I supposed to look at?*

Look at your proxy, if you have one. For a deployment on the Claude API, the places where the results table of "Test Auto mode checks on one device" mentions a gateway refer to the proxy that you configured with a base URL key.

The goal of the test stays the same: confirming, for each model your users can select, that the provider reviews Claude's actions. It passes when the diagnostic report has a `verdict` line and no `no_verdict` line.